`external_storage_id` (String) is the only required argument of the `anthropic_beta_external_storage` data source in the Anthropic Terraform provider. It holds the External Storage ID, which starts with `estrg_`. There is one exception: through Claude Platform on AWS, storage whose `provider_config.type` is `aws` uses its bucket ARN as the ID.

```
arn:<partition>:s3:::<bucket_name>
```

Here `<partition>` is the partition of the bucket's region. The read-only `id` attribute follows the same format.